**Worked example: reading one Connector Request**

An administrator of a Claude Enterprise organization wants to see what members have asked for in claude.ai's connector directory. She calls the Connectors API of the Claude API, a beta that is closed to Claude Platform (Claude Console) organizations and to organizations with HIPAA readiness enabled:

```bash
curl https://api.anthropic.com/v1/organizations/connector_requests \
    -H 'anthropic-version: 2026-10-21' \
    -H 'anthropic-beta: ce-connectors-2026-09-16' \
    -H "Authorization: Bearer $ANTHROPIC_API_KEY"
```

One element of the returned `data` array, with placeholder values, has this shape:

```json
{
  "blocked": true,
  "connector_id": "connector_id",
  "created_at": "2019-12-27T18:11:19.117Z",
  "directory_connector": {
    "id": "id",
    "description": "description",
    "directory_url": "directory_url",
    "name": "name",
    "type": "directory_connector",
    "url": "url"
  },
  "latest_requested_at": "2019-12-27T18:11:19.117Z",
  "resolution_id": "resolution_id",
  "resolved_at": "2019-12-27T18:11:19.117Z",
  "resolved_by": {
    "email_address": "email_address",
    "name": "name",
    "type": "user_actor",
    "user_id": "user_id"
  },
  "status": "approved",
  "type": "connector_request"
}
```

The `type` of `connector_request` marks the object as a Connector Request, which gathers all member requests for a single directory connector. The nested `directory_connector` describes that connector with `id`, `name`, `description`, `url`, `directory_url` and `type`. Its `id` is what identifies the whole record, since no top-level `id` exists. The remaining fields are `status`, `blocked`, `connector_id`, `created_at`, `latest_requested_at`, `resolution_id`, `resolved_at` and `resolved_by`, and here `resolved_by` is a `user_actor` with `user_id`, `name` and `email_address`.

From `"status": "approved"` she learns two things: no member is currently waiting, and the latest decision was an approval. That decision could have come through the Connectors API or from an owner in claude.ai. A refusal would read `denied`. If a member asks for the connector again tomorrow, this same record returns to `pending`.